A market research agent compiles long reports while a survey-analysis job runs in the background. One response gets cut off at the output limit, and the developer has to decide whether the partial text belongs in the saved history.

The background job is an async tool call on the Claude Messages API, answered with a `running` result until its outcome is ready. Anthropic's example Python loop for async tools continues after tool calls, and after an ended turn while a call is running. When a response stops for another reason, such as `max_tokens`, the loop does two things: it ends, and it leaves that response out of `messages`. Its `finally` block then cleans up. That block stops the work of any call that is still running, such as the survey analysis, and ends the call with a `failed` result in `messages`.